**Worked Example: What Loads When a Claude Skill Is Used**

A skill, in Anthropic's guide to building skills for Claude, is a folder built around an instruction file called SKILL.md. The guide describes how its contents reach Claude through progressive disclosure, a system with three levels. Consider a hypothetical skill for writing weekly project reports, and follow what the guide says happens at each level.

*Before any report is requested.* The first level, the YAML frontmatter of SKILL.md, is always loaded in Claude's system prompt. It gives just enough information for Claude to know when the skill should be used, without loading the whole skill into context. If the user asks about something unrelated, the frontmatter is the only part of the report skill that has to be present.

*When the user asks for a weekly report.* The second level is the SKILL.md body, which contains the full instructions and guidance. The guide says it is loaded when Claude thinks the skill is relevant to the current task, and a request for a report is such a task.

*While the report is being written.* The third level consists of linked files, meaning additional files bundled within the skill directory. Claude can choose to navigate and discover them only as needed. If the report instructions are sufficient on their own, those files can stay unread.

Anthropic's stated reason for the three levels is that they minimize token usage while maintaining specialized expertise.